`followSession` stands for the event loop you write to accompany the session tool runner, the Go SDK helper that executes custom tools for Claude Managed Agents. This loop is what sends the `user.message`. It also has to reconnect until the turn is over, since the standard pattern stops the runner as soon as `followSession` returns by cancelling `runCtx`, the context given to `client.Beta.Sessions.Events.NewToolRunner`.

```go
runCtx, stop := context.WithCancel(ctx)
go func() {
    defer stop()
    followSession(runCtx)
}()
```